A university lecturer preparing a class on software quality wants to show students that reviewing code can mean more than ticking boxes, and she is looking for a company that designs around this idea.

Greptile offers one. Anthropic's case study says most AI code review tools scan a pull request, run a fixed checklist and surface findings in a predictable sequence. Greptile treats review as an investigation instead, because a skilled engineer who spots something unusual digs deeper, examines context, traces history and connects dots across the codebase. Co-founder and CEO Daksh Gupta stated the goal: "We wanted to build a system where Greptile could be truly multi-hop and autonomous—where every step reveals new information, and the next step can be based on that information instead of following a rigid flowchart." Greptile built that system on the Claude Agent SDK.